Once a quarter is the minimum frequency for reviewing and refreshing a one-page sales reference on a competitor, and a major announcement from that competitor calls for an update right away. Upkeep also draws on the sales team's feedback about won and lost deals, and on tracking which prepared answers to prospect objections work best. These four practices are the Battlecard Maintenance guidance in the competitive-brief skill of Anthropic's marketing plugin.